Every month a logistics analyst named Tomasz reports how often his company's scheduled agent ran. His script downloads the whole history and discards everything outside the month, and records at midnight sometimes land in two reports. In Claude Managed Agents (beta), `GET /v1/deployment_runs` lists deployment runs, the records of a deployment firing, and it filters them by creation time with four optional date-time query parameters. `created_at[gt]` means strictly after and `created_at[lt]` means strictly before, so both are exclusive. `created_at[gte]` means at or after and `created_at[lte]` means at or before, so both are inclusive.

Pairing an inclusive start with an exclusive end puts each boundary record in exactly one month:

```bash
curl -G https://api.anthropic.com/v1/deployment_runs \
    --data-urlencode 'created_at[gte]=2026-11-01T00:00:00Z' \
    --data-urlencode 'created_at[lt]=2026-12-01T00:00:00Z' \
    -H 'anthropic-version: 2026-10-21' \
    -H 'anthropic-beta: managed-agents-2026-04-01' \
    -H "Authorization: Bearer $ANTHROPIC_API_KEY"
```